After a nightly run, the developer of a database-migration assistant notices that Claude Opus 5.6 spent slightly more than the 64,000 tokens it was given for one job. She suspects a bug in how the API enforces the number.

No bug is implied. The number is a task budget, set in `output_config.task_budget` on the Messages API (beta, header `task-budgets-2026-03-13`), and it covers the full agentic loop of thinking, tool calls, tool results and output. Task budgets are advisory: a soft hint, not a hard cap. The API does not stop Claude at the budget. Claude Opus 5.6 uses a running countdown to pace itself, and it might occasionally go over when it is in the middle of an action that would be more disruptive to interrupt than to complete. The limit that is enforced on output tokens is `max_tokens`, which applies per request.